A site reliability engineer exports Claude Code's telemetry to a collector through OpenTelemetry. On an older version she found a puzzle: when her own instrumented service was started through the Bash tool, it picked up the endpoint she had configured for the CLI.

The service was inheriting the CLI's `OTEL_*` environment variables. Since Claude Code 2.1.128, subprocesses no longer inherit them. The change covers four kinds of subprocess: Bash, hooks, MCP and LSP. As a result, OTEL-instrumented apps run through the Bash tool no longer pick up the CLI's own OTLP endpoint, the address to which it sends telemetry.

Her fix is to update to 2.1.128 or later. She also reviews her hooks and MCP servers, because any that relied on inherited `OTEL_*` values no longer receive them from Claude Code.